**`file_id` or base64 for media referenced across turns**

A `file_id` or base64 data is the way to send an image or document that a Claude API conversation will reference across turns under preserved thinking, the feature that checks replayed `thinking` blocks against the earlier conversation. The choice has to be made on the first request that carries the content. Converting later does not help, because switching an earlier block away from a `url` source is itself an edit to the history.